The `memory_store` resource connects a session in Claude Managed Agents (beta) to a memory store, which is memory that lasts across sessions. Memory stores support preconditions, versions and redaction. When the session uses a self-hosted sandbox, where tools run in your own infrastructure, the SDK worker syncs a local copy of the store. Attaching a store is a session call and uses the `managed-agents-2026-04-01` header, while memory store endpoints use `agent-memory-2026-07-22`. Sending both headers on a memory store request returns a 400.